# Self-test: true or false on Claude Code 2.1.333

Judge each statement about Claude Code 2.1.333 (November 30, 2026), then read the answer.

**1. Local `/code-review` runs began following the root REVIEW.md on the repository's default branch.**
True. This was the REVIEW.md support that the release added.

**2. `CLAUDE_CODE_DISABLE_POWERSHELL_PARSER_OVERLAP=1` lets a slow PowerShell parser keep running beside its retry.**
False. The variable was added for the opposite purpose: it stops the slow parser before the retry starts, so the two don't run together.

**3. On self-hosted runners, a resumed subagent is warned repeatedly about lost files.**
False. The notice is one-time. It goes to a subagent resumed by a new Claude Code process, on any runner, and says that earlier unpushed file changes may be gone.

**4. VS Code has always told users when an MCP server asked for input that the panel cannot show.**
False. That request used to be declined silently, and 2.1.333 added a notice for it.

**5. In VS Code, the note about Claude writing over a file that the editor can't show appears in two places.**
True. The release added it to the diff tab and to the permission prompt.

**6. A VS Code user gets no sign that a fallback model answered.**
False. The release added a note in the conversation for that case.